**Worked example: a week with the IP Legal plugin**

Consider a lawyer who looks after a company's intellectual property (IP) and uses IP Legal, a plugin from the Claude marketplace. She has already completed the plugin's cold-start interview, so her practice profile, the written record of her IP practice, is in place.

The week's report from `ip-renewal-watcher` is waiting in the channel she configured. This scheduled agent, which runs weekly by default, has read the IP portfolio register, worked out what is due and ranked the deadlines.

Later she notices another business using a name close to one of her company's marks. To assess whether someone is infringing, she turns to `infringement-triage`, a skill that covers trademark, copyright, patent and trade secret. It gives her a flag list setting out the factors on each side. The list is not a finding of infringement.

She decides to assert the company's rights and runs `cease-desist` in send mode, which drafts a demand letter calibrated to her enforcement posture. Had the company been the recipient of such a letter, the same skill's receive mode would have triaged it.

Finally, the person listed as her escalation contact changes. Because only one item in the profile is affected, she uses `customize`, which guides a single change without re-running the whole interview. Risk posture, portfolio scope and brand protection strategy can be adjusted the same way.